**Q: I've reviewed analysts' work for years and keep my own list of classic mistakes. Which ones does the validate-data skill in Anthropic's Data Analyst plugin screen for?**

A: The skill tells Claude to review an analysis systematically against a catalog of seven common analytical pitfalls:

- join explosion
- survivorship bias
- incomplete period comparison
- denominator shifting
- average of averages
- timezone mismatches
- selection bias

Join explosion, to take the first, is described as a many-to-many join that silently multiplies rows, inflating counts and sums. This pitfall review is the third step of the validate-data workflow. It comes after the methodology review and the pre-delivery QA checklist, and before the step that verifies calculations and aggregations.